`extract_fields` is the Python function in the Claude Cookbook guide "Content policy enforcement with Claude" that returns typed fields from an ad submission. It takes the submission (text plus targeting metadata), the extraction schema, the active ruleset's model-judged derived fields, and a path to the creative image, and reads them together. For the guide's synthetic sportsbook ad, the result included `ad_category: "gambling"`, `age_gate_shown: 21` and `disclaimer_text: "Gamble Responsibly."`.

```python
fields = extract_fields(submission, schema, active.get("derived_fields", {}), image_path=img_path)
```